**`CLAUDE_CONFIG_DIR` and paths in a Claude Code `env` block**

`CLAUDE_CONFIG_DIR` is a Claude Code variable that takes a path, and in a settings file's `env` block that path must be absolute:

```json
{
  "env": {
    "CLAUDE_CONFIG_DIR": "/home/you/.claude-work"
  }
}
```

The reason is that Claude Code copies `env` values into its environment exactly as written. No shell handles them, so `~` and `$HOME` remain literal text. Note too that project and local settings files can't set this particular variable.